# How to register the Claude API token audience in Microsoft Entra ID

With Workload Identity Federation (WIF), an Azure workload trades an Entra-issued token for an Anthropic access token. The Entra token has to be requested for an audience, and Entra issues tokens only for audiences that exist in the tenant as an app registration with a service principal. Create that registration first. One is enough, because every workload in the tenant can request tokens for it.

Run these Azure CLI commands in order:

```bash
# 1. Create the registration and keep its client ID.
APP_ID=$(az ad app create --display-name claude-api-federation --query appId -o tsv)

# 2. Set the identifier URI and ask for v2.0 access tokens.
az ad app update --id "$APP_ID" \
  --identifier-uris "api://$APP_ID" \
  --set api.requestedAccessTokenVersion=2

# 3. Add the service principal.
az ad sp create --id "$APP_ID"
```

The second command makes two choices. Its identifier URI follows the `api://<APP_ID>` format, which Entra accepts everywhere. An address like `https://api.anthropic.com` may look more descriptive, but most tenants cannot register it, since `https://` identifier URIs are limited to domains your own tenant has verified. The command also sets `requestedAccessTokenVersion` to 2, so tokens for this audience come out as v2.0, the version the standard Azure setup for the Claude API assumes.

The third command creates the service principal that lets the audience resolve in your tenant.

If you reuse an existing registration, it may emit v1.0 tokens, which have different claim names and values. Decode a sample token and read its `ver` claim before writing the Anthropic federation rule, the rule that matches the token's claims.

When the registration is missing, token requests fail with a "resource not found in tenant" error. Managed identity endpoints report it as `AADSTS50001`, and the Entra token endpoint reports it as `AADSTS500011`.